**Claude Desktop naming rules for marketplaces and plugins**

Claude Desktop accepts a marketplace or plugin name only when it uses letters, digits, `.`, `_` and `-`, starts with an alphanumeric character, and has at most 128 characters. It also reserves three marketplace names: `org`, `org-provisioned` and `unknown`. A marketplace whose `name` breaks these rules is rejected by Claude Desktop, and a plugin entry with an unacceptable `name` is dropped. Claude Code's `claude plugin validate` reports the Claude Desktop findings for `marketplace.json` at the Warning level only.